**Q: If a single MCP tool can run any action from a catalog, how do bad IDs and wrong parameters get caught?**

In the search + execute pattern from the `build-mcp-server` skill of the mcp-server-dev plugin, the `execute_action` handler performs those checks itself. The tool accepts `action_id` as a string and `params` as an open record. The handler looks the ID up in `CATALOG`, the list of actions, and throws an "Unknown action" error when nothing matches. It then validates `params` against that action's `paramSchema`, dispatches the action and returns the result as text.

```typescript
server.registerTool(
  "execute_action",
  {
    description: "Execute an action by ID. Get the ID and params schema from search_actions first.",
    inputSchema: {
      action_id: z.string(),
      params: z.record(z.unknown()),
    },
  },
  async ({ action_id, params }) => {
    const action = CATALOG.find(a => a.id === action_id);
    if (!action) throw new Error(`Unknown action: ${action_id}`);
    validate(params, action.paramSchema);
    const result = await dispatch(action, params);
    return { content: [{ type: "text", text: JSON.stringify(result) }] };
  },
);
```